Developers at Hannah's game studio work in the Code tab of Claude Desktop on their own laptops. As the IT administrator, she wants telemetry from those local sessions to carry a department label and a recognizable service name.

She sets `OTEL_RESOURCE_ATTRIBUTES` (custom attributes), `OTEL_SERVICE_NAME` (the service name) or both in the `env` block of a Claude Code MDM policy or managed settings file:

```json
{
  "env": {
    "OTEL_RESOURCE_ATTRIBUTES": "department=engineering",
    "OTEL_SERVICE_NAME": "engineering-claude-code"
  }
}
```

Two conditions must both hold before local Code tab sessions use these values. The policy or file must not set the `policyHelper` key, and developers must run Claude Desktop v4.20458.0 or later with a Claude account. Hannah therefore checks her existing policy for `policyHelper` and confirms the Desktop version on the laptops before deploying.